**Which Zoom interface creates, moves, lists or deletes a meeting**

Putting a new meeting on the schedule, rescheduling or updating one, getting a deterministic list of scheduled meetings, and deleting either a meeting or an occurrence all belong to one interface in the Zoom plugin for Claude. That interface is the Zoom REST API and not Zoom MCP. The assignment comes from the plugin's `zoom-mcp` skill, under the heading "What To Use Instead for CRUD" in its meeting-lifecycle example. The plugin is published in `partner-built/zoom-plugin` of the `anthropics/knowledge-work-plugins` GitHub repository.